**`unreadable` and `not_applicable` label results in Inference hooks**

`unreadable` and `not_applicable` are two values of `sensitivity_labels.type` in a file frame, the request that Inference hooks (Claude Enterprise only) send to an AI security server for an upload covered by a beta file check. `unreadable` means the file can hold a Microsoft Purview label, but Anthropic couldn't read one for a reason that lies in the file. Its `reason` is `encrypted`, `legacy_binary`, `damaged`, `too_large`, or `null` when no other reason fits. `not_applicable` means Anthropic doesn't read labels from that kind of file, such as an image or a text file.

```json
"sensitivity_labels": { "type": "unreadable", "reason": "damaged" }
```